**Design note: keeping Google Drive organized after the first Claude in Chrome cleanup**

A single cleanup with the Claude in Chrome browser extension sorts the files that exist today. New unsorted files and duplicates keep arriving, so a lasting setup has three parts.

**A prompt that states the system.** On a first pass, the user may describe the organization they want or let Claude derive one from the Drive's contents. Folders to preserve and any preferred naming convention belong in the prompt. Follow-up requests cover the other recurring chores: moving files unopened for over a year to an Archive folder without deleting them, renaming files like "Document (3)" from their contents, and trashing duplicates, in bulk or singly, once the user has confirmed which version to keep.

**A saved version of that prompt.** After the folder preferences are refined, the user asks Claude to save the prompt as a skill with a name such as drive-organize. Listing the preferred folder names and file categories makes future cleanups match the existing system. Typing "/" and selecting the skill brings it back. Users who still have the classic side panel save a shortcut instead, by clicking the shortcut icon below the prompt.

**A schedule.** Monthly maintenance is configured in Claude Desktop as a scheduled task. The task uses the same prompt with one added line that asks Claude to use Claude in Chrome, and it is set to require the user's computer. Claude then runs the workflow automatically and sends a notification when something needs review. The task works only while the computer is awake, with Claude Desktop and Chrome both open.